Subtitle translators work through a film scene by scene in one long conversation with Claude. Their tool has a "think harder" switch that changes the reasoning settings per message. Long films run out of room sooner than the visible text suggests, and cache hits vanish whenever someone flips the switch.

Both symptoms come from how thinking works on the Claude API. Thinking counts against the context window, so the room that a session uses is more than the text on screen.

Prompt caching bills earlier turns, thinking included, at the cache read rate, which differs by model. Some changes invalidate that cache. The tool should keep the thinking settings the same through a conversation so that the cache keeps matching. Thinking block clearing removes blocks from earlier turns, but Claude loses that reasoning and the cache misses from the first cleared block.